A developer at a property management company assumes that, since Helm pulled the update without complaint, the software joining Claude to the maintenance ticket system must be authentic. A clean pull doesn't show that. For MCP tunnels in Claude Enterprise, Anthropic's release workflow signs three artifacts: the Helm chart, the `tunnel-gateway` image (the proxy) and the `tunnel-client` image. Helm, Argo CD and Docker don't check those signatures.

The check is therefore the developer's job, and it is due before each install or upgrade, not only the first one. He uses cosign 3 or later to check the signature and the provenance of all three artifacts, using the digests listed on the MCP tunnel releases page. He changes no deployment file until the release has passed.